**Questions and answers: the two places connectors appear in legal-builder-hub setup**

The `cold-start-interview` skill of the `legal-builder-hub` plugin (anthropics/claude-for-legal) deals with MCP connectors twice, for different purposes.

**What is the first place?**
Part 0 of the interview checks the plugin's own integration, Slack. The skill calls a connector *available* when it is listed in `.mcp.json` and *connected* when it actually responds. Claude is instructed to show ✓ only after a successful tool call such as a list or search, ⚪ "configured but not verified" when no test is possible, and ✗ when the connector is not found, together with the manual fallback and connection steps.

**What steps does it give if Slack is missing?**
Its example wording sends Claude Cowork users to Settings → Connectors → Add → Slack to sign in. Claude Code users add the Slack MCP to their config or use `/mcp`.

**What is the second place?**
The `connectors:` field of `allowlist.yaml` concerns connectors that community skills declare. It sits beside `mode:`, `registries:`, `publishers:` and `licenses:` in the schema defined in `skill-installer/references/allowlist.md`. The skill also summarizes the policy under `## Sources I trust` in the profile so that a person can read it.

**What fills that field?**
It remains empty unless the user provides approved MCP server URLs.

**What does an empty field do?**
In restrictive mode, the fail-closed setting, skills that declare any connector are refused. The skill warns about this with the prompt: "Restrictive mode needs a connector allowlist — paste approved MCP server URLs, or I'll leave it empty and skills declaring any connector will be refused."